A standalone crop tool, one that returns a selected region of an image cropped and enlarged, helps Claude Fable 5.1 on complex visual inputs even with no container behind it. It is the fallback for cases where operating a container is too much overhead. The full benefit still comes from running the model as an agent with a container that holds the raw images or videos and libraries such as PIL and OpenCV.